**Q: Say a rep using the Sales Analytics Agent plugin asks to update a deal record in Salesforce. Since the skill doesn't write anything, I'd guess it just stays out of that kind of request?**

That guess is mistaken. Sales Analytics Agent, a Claude marketplace plugin for Salesforce pipeline reviews, includes a skill called salesforce-ask, and that skill's description addresses this case directly: "Load for record change requests to check limits." A request to change a record is thus one of the stated reasons to load the skill, and the purpose of loading it is to check limits.

You are right that the skill only reads. Write capability sits in the plugin's included Salesforce server, which can create, update and delete records that the user's account can edit. Blocking that server's write tools is how read-only access is enforced.